Fast mode, effort level and inference geography are all configured in one place on a Claude Managed Agents agent: next to the model ID. They are the optional keys `speed`, `effort` and `inference_geo`, set alongside `id`, as in this example for a model that has fast mode:

```json
{"id": "claude-opus-5-5", "speed": "fast"}
```

If none of those settings is wanted, the bare ID string is enough. Either form is the value of the required `model` field. Setting `inference_geo` on a model without geographic inference pinning support returns a 400.